**Q: I dropped a system message into my Claude API conversation to set effort for a single step. Is the message alone enough, and can it sit anywhere?**

The message is only one of two parts. Per-message effort uses a request shape made of a system message plus a beta header, so you need to send both. Placement is not free either: there is a rule for where the message must go.

You will find that rule at `https://platform.claude.com/docs/en/build-with-claude/effort-per-message.md`. Since you want the change for one step, check what the page says about when a change takes effect and how long it holds. It also lists the errors and restrictions, and names the platforms and models that support per-message effort, which you should verify for your own deployment.